The code is finished and the tests pass, but Jun, a mobile developer contributing to the Anthropic SDK for Python for the first time, is staring at an empty text box and does not know what reviewers expect to read.

The CLAUDE.md guide in `anthropics/anthropic-sdk-python` says a pull request description covers three things:

- what was wrong, with a before-and-after example,
- what changed,
- how the author knows it works.

Jun shows the faulty result beside the corrected one, summarises his edit, and points to the test that failed before the change and passes after it.

Two days later he pushes commits that extend the fix to another method. The guide's "Keep it current" rule applies: the description is updated when later commits change the scope, so he revises it to match.